**A project that users can open but the inventory cannot find**

An engineer at a design agency maintains a dashboard that inventories the team's Claude projects. Her script marks a project as deleted whenever a lookup fails. A colleague then points out that one "deleted" project is open on his screen.

The script assumes too much. The Compliance API returns a 404 `not_found_error` such as `No project is found with the provided id.` when a project ID does not exist or has been deleted. But the Compliance API doesn't return every project in the new projects experience, so the same error can appear for a project that still exists.

A 404 alone is therefore not proof of deletion. She should check the ID against recent `claude_project_created` or `claude_project_deleted` activities in the Compliance API Activity Feed before changing the project's label.